A company selling an inventory forecasting product has Claude build plots in a sandbox. Its services are written in several languages, and one team has been asking Claude to print file contents as text so that they can rebuild the images by hand.

Direct download replaces that workaround. The Claude API's code execution tool runs commands and creates files in a sandboxed container, and the files it creates in the Files API are fetched by ID with `GET /v1/files/{file_id}/content`. Each client has an equivalent:

| Client | Call |
| --- | --- |
| CLI | `ant files download` |
| Python, TypeScript, Ruby SDKs | `client.files.download()` |
| C#, Go SDKs | `client.Files.Download()` |
| Java, Rust SDKs | `client.files().download()` |
| PHP SDK | `$client->files->download()` |

A Go service uses the capitalized form, while a TypeScript service uses the lowercase one. These files stay available until the company deletes them.